A startup founder has sold exactly half of her company's outstanding shares to an investor. Reading a contributor agreement from Anthropic, she asks whether an even split is enough for the investor to be treated as running the company.

Under the claude-code-playground Individual Contributor License Agreement (CLA) v2.2, it is. The agreement defines "control" of an entity in three alternative ways: (i) the power, direct or indirect, to cause its direction or management, whether by contract or otherwise; (ii) ownership of fifty percent (50%) or more of the outstanding shares; or (iii) beneficial ownership of the entity. Any one test suffices, and a 50% stake meets the second. The definition matters because the agreement treats a contributing entity and the entities that control it, are controlled by it, or are under common control with it as a single Contributor.